**Three ways a response ends in Claude Code, and the hook event for each**

A hook that should react to the end of a response in Claude Code has to match how the response ended. If the user interrupts, the event to use is `Interrupt`. If an API error occurs, Claude Code fires `StopFailure`. Neither case triggers the event for a normal finish, which fires every time Claude completes its response and is called `Stop`.